Once a claude.ai chat is deleted, the Compliance API offers no way to list its leftover files by chat. A Claude Enterprise organization that plans to delete files Claude gave a user therefore gathers the IDs first, while the chat exists. The IDs start with `claude_file_` and appear in two places: `generated_files`, and `files` on assistant messages. Both come from Get chat messages, which stops returning them after the chat's deletion and is not guaranteed to list every remaining file.